# Decision Guide: Significant Risk or Non-Significant Risk?

Step 2A.4 of the research reference in the clinical-trial-protocol skill (Anthropic's anthropics/healthcare repository) is called IDE Risk Determination. IDE, short for Investigational Device Exemption, is the pathway the skill uses for medical devices. The step applies whichever regulatory pathway the device follows, and it asks Claude to sort the device into Significant Risk (SR) or Non-Significant Risk (NSR) per 21 CFR 812.3(m).

**Ask four yes-or-no questions.** The skill counts a "yes" to any one of them as an SR signal.

1. Is the device implanted, meaning permanent, in place more than 30 days, or an invasive implant?
2. Does it sustain or support life?
3. Is it of substantial importance to diagnosis or treatment?
4. Could its failure cause serious injury or death?

**Check precedent.** The fifth factor works differently. Claude is to look at whether similar devices were classified as SR or NSR and match that precedent.

**Read off the approvals.** IRB stands for institutional review board.

| Determination | Approval the skill lists |
|---|---|
| SR | FDA IDE approval and IRB approval |
| NSR | IRB approval only |

**Write it down.** A bare label does not complete the step. The skill directs Claude to document the rationale, citing the specific 21 CFR 812.3(m) criteria that apply and including an analysis of precedent.

The skill's README warns that its protocols are preliminary and do not constitute an official FDA or IRB determination or approval.